**Decision guide: non-beta or beta path in the Anthropic Java SDK**

A Java project that uses Claude has to settle which client path each request takes, because the path fixes the package that its types come from. These questions lead to the answer.

**Does the plan rely on the Agent SDK?** That SDK has no Java version yet. What Java does have is support for the Claude API itself, plus tool use with annotated classes, which is in beta.

**Does the request use a type with a `Beta` prefix?** `BetaContextManagementConfig`, `BetaMcpToolset` and `BetaRequestMcpServerUrlDefinition` are beta-endpoint types in `com.anthropic.models.beta.messages`. A request that needs them goes through `client.beta().messages()`. The same package supplies `BetaMessage`, `BetaStopReason` and a `MessageCreateParams` of its own.

**Does the request need only non-beta types?** Then call `client.messages()` and import from `com.anthropic.models.messages.*`.

**Which tool classes apply?** The naming follows the path:

| Client path | Tool class pattern | Package |
|---|---|---|
| `client.messages()` | `Tool*`, such as `ToolBash20250124` or `ToolTextEditor20250728` | `com.anthropic.models.messages` |
| `client.beta().messages()` | `BetaTool*` | `com.anthropic.models.beta.messages` |

**Is a beta flag needed?** Constants for beta flags are on the `AnthropicBeta` class. It is imported from `com.anthropic.models.beta`, with no `.messages` at the end:

```java
import com.anthropic.models.beta.AnthropicBeta;
import com.anthropic.models.beta.messages.BetaMessage;
import com.anthropic.models.beta.messages.MessageCreateParams;
```